**`claude_project_id` as a second grouping**

`claude_project_id`, placed beside `tags.claude_apps[cost_code]`, lets a Usage and Cost Analytics API report show how much of each tag value's cost arose in claude.ai projects. In the Python SDK's `client.beta.organization.analytics.cost.list` call:

```python
group_by=["tags.claude_apps[cost_code]", "claude_project_id"]
```

For each value, sum the rows that carry a project ID. Check the limits on grouping by `tags.claude_apps` before adding this dimension. Reports with chat and session tags are in beta for eligible Claude Enterprise organizations.